One estimate says that caching a reference document embedded in a Claude prompt would cut part of the input bill. A second says that deleting the document would cut input spend as well. Adding the two gives a wrong total: once the document is gone, nothing of it remains to cache, and both estimates were built on identical tokens. Savings ceilings related in this way are called mutually exclusive, and the lower-ranked one on a Claude API cost shortlist is deflated for the overlap.